**Exercise with solution: planning keys for a parent with three organizations**

*Setup.* A company has three organizations under one parent organization. The parent is enrolled in Centralized Management, and one of the three is on the Claude Enterprise plan. An internal tool uses an older Admin API key from claude.ai that holds `read:org_audit` and works across all three organizations. The tool also reads members and invites. Separately, the finance team wants a single report of usage and cost.

*Questions.* (a) Has the older key lost its cross-organization access? (b) If the team replaces it, which keys does it create? (c) What does finance need?

*Solution.*

(a) No. Existing keys that work across all organizations retain that access, whether they came from claude.ai or from the Claude Console.

(b) Four keys. The first spans the parent and is created on the API keys page of admin.claude.com. In place of `read:org_audit`, it gets `read:compliance_activities`, `read:compliance_user_data`, `read:compliance_org_data`, and `read:rbac_groups`. A parent organization owner has to create it, because it includes Compliance API scopes. The other three are `read:members` keys, one made in each organization, since reading members, invites, or custom roles requires them.

(c) A `read:analytics` key at the parent organization level, which reports usage and cost across the parent. The company meets both conditions: Centralized Management, and at least one organization on the Claude Enterprise plan. A parent organization owner or admin opens https://admin.claude.com/api-keys under **Identity and access**, clicks **Create key**, names the key, and selects `read:analytics`.